**The `npm` plugin source in Claude Code**

An `npm` plugin source tells Claude Code to fetch a plugin as an npm package. It goes in a plugin's entry in `marketplace.json`, the file that defines a plugin marketplace. The source takes three fields. `package` is a registry package name such as `@<SCOPE>/<NAME>`, a name with a version appended such as `@<SCOPE>/<NAME>@2.0.0`, or an `https` link to the package's tarball file. `version` selects a release when the package name carries no version. `registry` is a registry URL for a package that isn't on the default registry.